To keep Claude Code's sandboxed Bash commands isolated from the network but no longer isolated from the filesystem, use `sandbox.filesystem.disabled`. Network isolation continues to apply after filesystem isolation is switched off. Project settings (`.claude/settings.json`) and local settings (`.claude/settings.local.json`) are not valid places for this key. Put it in your user file, `~/.claude/settings.json`, or have your organization deploy it through managed settings.